**Blast Radius: commands it misses**

Blast Radius is a Claude Code mod that holds risky shell commands for review. It works by reading the command text and doesn't parse shell fully, so some dangerous forms aren't caught:

- `$(...)`, aliases, `eval` and `bash -c "..."`
- `xargs rm`, `find -delete` and scripts that call `rm`
- wrappers such as `timeout 5 rm`, `doas rm`, `time -p rm` or `env -i rm`

It can also err in the other direction and hold a few harmless commands, such as a commit whose message contains `; rm -rf`.